**Am I right that the Patsnap IP Plugin's novelty skill treats novelty and inventive step as two separate findings?**

That's right. The `ip-novelty-search` skill in the Patsnap IP Plugin for Claude reports novelty and inventive step separately. The skill is used when checking whether an invention or technical proposal is new. It compares the features of the invention or proposal with the closest patents and verifies the decisive evidence before reporting. If the starting point is instead an R&D problem that has yet to become a patentable idea, the plugin has a different skill for that, `ip-innovation-harvesting`.